An author whose Model Context Protocol (MCP) proposal, known as a SEP, is closed for not fitting a working group's roadmap can appeal to the Core Maintainers, and the person who closed it must have documented the reasons. The closing power is part of SEP triage, which Working Group Leads may perform within their own scope area. Sponsoring a SEP is open to both Maintainers and Working Group Leads. The MCP Contributor Ladder, SEP-2148 of 2026-01-15, sets out these rules in its Final, historical text.